A website-builder charges customers per automated code fix, so its developer needs to know what a second opinion from a stronger model would add to each job on Claude Opus 5.5.

The advisor tool, a beta feature, lets the working model (the executor) consult a frontier model on demand. Anthropic measured a close case on an internal agentic-coding benchmark: Claude Opus 5.5 at `high` effort with a Claude Fable 5.1 advisor. The advisor was consulted about 1.4 times per attempt, and 4% of attempts received no advice. The pairing scored 90.1% at $2.92 USD per attempt, about 2.1 times the executor's cost alone, for a 1.7-point gain at the edge of run-to-run noise.

That result lands about on Claude Opus 5.5's own effort curve, so the advisor bought about what more effort does. The developer should sweep effort before paying for a pairing.